An engineer covering for a product manager drafts a note to users that lists three ticket numbers and explains how a background job was rewritten. A colleague in customer success reads it and cannot tell what changed for the people who pay for the product. The stakeholder-update skill in Anthropic's product-management plugin gives two pieces of advice for customer updates that apply here. First, leave out internal jargon, ticket numbers and technical implementation details. Second, frame everything in terms of what the customer can now do, not what the team built. The skill's view is that customers want to know how a change benefits them and how to get started. The engineer therefore deletes the ticket numbers and the account of the rewrite, and describes the task that users can now complete.